The commented-out `workspaceId` line under `api.wif` in the MCP tunnel Helm chart's `values.yaml` applies when a Claude Platform MCP tunnel (research preview) is in a workspace other than the organization's default.

```yaml
api:
  wif:
    workspaceId: "wrkspc_..."
```

Setting the value is half of the job. The federation rule's service account must also be added to that workspace, because the Tunnels API authorizes requests against the service account's workspace memberships.